**What `helm uninstall` removes from a `cma-sandboxes` release**

`helm uninstall cma --namespace cma` takes down the dispatcher and the network policies of a `cma-sandboxes` release, the Helm install of Claude Managed Agents sandboxes on Kubernetes. It also removes what the chart keeps outside the namespace. One such object is the cluster-wide binding that lets the dispatcher ask the cluster who a sandbox's token belongs to. On `eks`, another is the RuntimeClass, when this release created it, so that release has to be removed last. Run the command only after every sandbox has been deleted.